**Q: Where do subagents get their effort setting in the Claude orchestration mode example? Is it a separate config, maybe behind a beta header?**

They share the main loop's constant, `EFFORT = "xhigh"` in the Python example, and setting effort at the top level of a Claude API request needs no beta header. Every subagent request is streamed with that effort and a 64,000-token output cap:

```python
with client.messages.stream(
    model=model,
    max_tokens=64000,
    system=subagent_system,
    output_config={"effort": EFFORT},
    tools=[BASH_TOOL, REPORT_TOOL],
    messages=messages,
    timeout=REQUEST_TIMEOUT_SECONDS,
) as stream:
    response = stream.get_final_message()
```

`stream.get_final_message()` supplies the complete response, which the loop then inspects. Changing `EFFORT` changes the level for the orchestrator and its subagents alike.